# Troubleshooting plugin archive uploads in Claude for Government

These entries cover `.zip` files dropped on the **Plugins** card. A marketplace archive is a zip that holds several plugins, with a marketplace listing that points at them.

**A plugin in the listing was not added.** Check where its entry points. An entry for a plugin hosted elsewhere is skipped, because only plugins whose files are packaged inside the archive are added. Each plugin needs its own subdirectory in the archive, with the listing pointing at it. Check also that the plugin was among those selected during the upload.

**An entry with the source `./` adds nothing.** A listing entry whose source is the archive root is not supported. For a repository laid out as a single plugin with its own marketplace file, remove that file and upload the rest as one plugin.

**A zip made on Windows is rejected.** Paths inside the zip must use forward slashes. `Compress-Archive` in Windows PowerShell 5.1 can write backslash paths. Rebuild the zip with File Explorer's **Compress to ZIP file**, which writes forward slashes.

**A repository downloaded as a ZIP is rejected.** The single top folder that wraps its contents is allowed, so look for dot-prefixed files. A plugin package may contain only `.claude-plugin/` and a root `.mcp.json` among such names. Remove `.github/` and `.gitattributes`; `.gitignore`, `.DS_Store` and `__MACOSX/` are dropped automatically. File and folder names must also be ASCII.

**The file is too large.** A marketplace archive can be up to 15 MB, and a skill or single plugin package up to 10 MB. Each plugin package is also limited to 50 MB uncompressed, including inside a marketplace archive.